The rollout plan at a museum audio guide company lists "create the S3 bucket" first and "tell Anthropic about it" second. The AWS change window is two weeks away, so the developer believes the whole project is blocked until then.

The order can be flipped. With customer-owned storage in Enterprise Frontier Safeguards (EFS, in beta), which places a workspace's Sealed Safety Data in your own bucket, the Admin API accepts a registration for an Amazon S3 bucket that doesn't exist yet. Registration creates an External Storage, Anthropic's record of the bucket rather than the bucket itself.

She can send the planned account ID, bucket name and region today. The Claude Console takes those registered details and fills in the setup file with them. That file still comes from the Claude Console, where an Organization Admin gets it.